The Microsoft 365 connector gives Claude read access to email, calendar, and chat content in a connected work or school account. In Outlook email, Claude searches threads and accesses message content and metadata, filtering by date, sender, subject, and other criteria. In Outlook Calendar, it reviews meeting summaries, attendee information, and content. In Teams, it accesses chat messages and channel discussions where the user is a participant.